**Q: How do I pull the history of what my Managed Agents deployments have actually run?**

Call the List Deployment Runs endpoint of the Claude API, `GET /v1/deployment_runs`, which is part of the Managed Agents beta. A deployment run records one attempt by a deployment to create a session. The response has two top-level fields. `data` is an array of `BetaManagedAgentsDeploymentRun` objects, one per run, and `next_page` is a cursor for fetching the following page of results.

```bash
curl https://api.anthropic.com/v1/deployment_runs \
    -H 'anthropic-version: 2026-10-21' \
    -H 'anthropic-beta: managed-agents-2026-04-01' \
    -H "Authorization: Bearer $ANTHROPIC_API_KEY"
```

With no query parameters, the request covers all deployments in the workspace and returns at most 20 runs per page.